`org_taint_added` is a Claude Compliance API activity type, returned by `GET /v1/compliance/activities`, that records a compliance marker being added to an organization. Such a marker is called a taint; one example is the marker that records the organization's HIPAA configuration. The `taint` field holds the marker that was added. The `workspace_id` field is the tagged ID of the workspace that the marker was applied to, and it is unset when the marker was applied at organization scope.